**When to revisit a nonprofit's AI use policy**

If staff keep bringing the policy owner a question that the AI use policy leaves unanswered, a nonprofit using Claude Team or Enterprise should reopen the policy without waiting. The same goes for wanting to connect a system containing client or donor data to Claude, and for any change Anthropic makes to its data handling. Absent those triggers, the regular checkpoint advised in Claude Academy's nonprofit tutorial is a 90-day reminder in the admin's calendar.